**`sendCommand` on `IZoomVideoSDKCmdChannel`**

`sendCommand(user, cmd)` is a method of `IZoomVideoSDKCmdChannel`, the Zoom Video SDK interface for the command channel that carries custom messages between participants. According to the Windows command channel example in the partner-built Zoom plugin, it returns a `ZoomVideoSDKErrors` value and delivers the command to the given user. Passing NULL as `user` sends the command to all participants instead.

```cpp
ZoomVideoSDKErrors err = m_cmdChannel->sendCommand(user, command.c_str());
```